**Matching `src` at any depth in a Claude Code hook**

In a project with several nested `src` folders, a Claude Code hook that should react to edits in all of them needs the condition `"Edit(**/src/**)"`. The shorter `"Edit(src/**)"` reaches just one folder, the `src` that sits in the working directory, plus whatever files are under it. Both patterns belong in the handler's `if` field, which filters file tool calls using permission rule syntax.

```json
{
  "type": "command",
  "if": "Edit(**/src/**)",
  "command": "/path/to/lint-check.sh"
}
```